A home-repair chat app gives ten-step faucet instructions as one paragraph after moving to Claude Fable 5.1. Its prompt still says "never use bullets or bold", a rule written because earlier models overused both in chat.

Claude Fable 5.1 leans the other way. It uses bold less and is less likely to reach for headers, lists, or quotation marks. The developer should remove the anti-formatting language or replace it with a rule saying when formatting is appropriate:

```text
Use lists and bullet points when asked to, or when the content is multifaceted enough that they help with clarity. If the person explicitly requests minimal formatting, always format your responses without bullet points, headers, lists, or bold emphasis, as requested. In conversational, personal, or emotional exchanges, keep to plain prose.
```